**Q: I come from network security, and my instinct says that simply limiting who can talk to the agent does a lot against prompt injection. Is that right, or too old-school?**

Your instinct matches Anthropic's "Zero Trust for AI Agents" guide. The guide acknowledges that reducing the attack surface is a traditional security technique, and it still calls it one of the most effective ways to mitigate prompt injection. The advice is to limit who or what can interact with the agentic system. If the system can be restricted to trusted personnel and trusted resources, a malicious actor's ability to hijack it is severely limited. The guide lists this measure next to input isolation and constitutional classifiers (AI-based systems that scan prompts and responses for manipulation attempts).